Writing and registering a custom detekt rule in the `anthropic-java-detekt-rules` module is followed by a separate step that turns it on for the Anthropic SDK for Java. The rule is enabled beneath the `anthropic:` key, and any `excludes` for it are set in that same place. In the anthropics/anthropic-sdk-java repository, the file that takes this edit is `config/detekt/detekt.yml`.